**testing-strategy: API endpoints**

The testing-strategy skill in Anthropic's Engineering plugin gives recommendations by component type, and its entry for API endpoints pairs three kinds of test with three targets. Business logic gets unit tests. The HTTP layer gets integration tests. Consumers, meaning the clients that depend on the API, are covered by contract tests. The entry reads in full: "Unit tests for business logic, integration tests for HTTP layer, contract tests for consumers".